**Classifying a primary endpoint before sizing a trial**

Which statistical questions a user is asked depends on what the trial's primary endpoint measures. A mean change or a score change counts as continuous. A proportion, a success rate or a response rate counts as binary. Survival or time to progression falls under time-to-event, a type described as "Not commonly used for primary endpoint in Phase 2/3, but possible". This three-way scheme is what Step 4 of the clinical-trial-protocol skill, from Anthropic's life-sciences repository, gives Claude to apply ahead of the sample size calculation.